A newsroom engineer is adding a search box so reporters can find the right chat room by typing part of its name. Since a search only looks things up, she expects to request a read permission, yet she cannot find one that fits. The granular scopes file in the Zoom plugin, part of Anthropic's knowledge-work-plugins repository, settles it. The Zoom Team Chat endpoint "Search user's or account's channels" is listed under a write-type OAuth scope:

```
team_chat:write:search_channels
team_chat:write:search_channels:admin
```

Team Chat scopes take the form `team_chat:<action>:<resource>`, and here the action is `write` even though the operation is a search. The endpoint lists both the plain scope and the `:admin` variant. For her search box, she picks one of these two names instead of looking for a read version.